**Cross-session messaging inbox socket: 30-second rule**

The inbox socket for cross-session messaging, the Claude Code feature that passes messages between sessions, was given a time limit in version 2.1.243 on August 25, 2026. Any connection that had not sent a complete line within 30 seconds was closed. Scripts that post to the socket should therefore open the connection once their data is ready.